An admin opens the Verification Portal to extend zero data retention (ZDR) to Covered Models for a Claude Platform vendor whose customers apply to Anthropic, and needs to know which terms count. The answer is the **Platform Zero Data Retention terms**; earlier acceptance of the Enterprise Frontier Safeguards terms is no stand-in. That admin must be someone allowed to accept them, and traffic separation comes first unless the vendor's only model has a later date from Anthropic. Missing terms are a matter for the account team.